**Process evidence for own-child messages in Claude Code**

Process evidence is one way Claude Code verifies that a post to a session's inbox socket came from that session's own child process, such as a hook. On Linux, including inside WSL 2, it works even after the child has exited. On macOS it works only while the posting process still runs. Native Windows has none, nor does a container where Claude Code is process ID 1. Where it's missing, Claude Code verifies a child that sent `CLAUDE_CODE_MESSAGING_TOKEN` in the opening auth line, the only method on native Windows:

```json
{"type":"auth","token":"<token>"}
```